Order matters when setting up chat with the Zoom Video SDK for Web: the session is joined first, and the chat client is fetched afterwards. The Zoom plugin's chat guide in the anthropics/knowledge-work-plugins repository lists this first among its key points, under the heading "Get ChatClient after joining". The reason it gives is that the call below only works once `join()` has been called.

```javascript
client.getChatClient()
```